# Worked example: keeping LF line endings with a Claude Code FileChanged hook

Suppose `data.csv` keeps gaining CRLF line endings, sometimes from Claude's edits and sometimes from an external export script. The `FileChanged` hook event fits because Claude Code detects changes with a filesystem watcher instead of inspecting tool calls. The hook runs whether an `Edit` or `Write` call, a script run through `Bash`, or a process outside Claude Code touched the file.

The configuration names the file in `matcher`:

```json
{
  "hooks": {
    "FileChanged": [
      {
        "matcher": "data.csv",
        "hooks": [
          {
            "type": "command",
            "command": "/path/to/normalize-line-endings.sh"
          }
        ]
      }
    ]
  }
}
```

That value does two jobs. Claude Code splits it on `|` and registers each segment as a literal filename in the working directory, which puts `data.csv` on the watch list. When a watched file changes, the standard matcher rules compare the same value with the file's basename to decide which hook groups run.

Save this script at `/path/to/normalize-line-endings.sh` and make it executable:

```bash
#!/bin/bash
FILE=$(jq -r .file_path)
if grep -q $'\r$' "$FILE"; then
  perl -pi -e 's/\r$//' "$FILE"
fi
```

`jq` pulls the changed file's absolute path from `file_path` in the JSON on stdin. The `grep` guard looks for a carriage return at the end of a line, exactly what `perl` strips. The rewrite triggers the hook once more, and that run finds nothing and exits without touching the file. A looser guard would loop forever, since `perl -i` rewrites the file even when it substitutes nothing and Claude Code reruns the hook after each rewrite.

To test it, ask Claude to append a CRLF line to `data.csv` with a `Bash` command. The file should end up with LF endings.